`max_characters` is an optional parameter of Claude's text editor tool that controls truncation when Claude views large files. It arrived in `text_editor_20250728`, released on July 28, 2025, and is compatible only with that version and later ones. The same release fixed some issues and was otherwise identical to `text_editor_20250429`. The parameter sits inside the tool definition of a Messages API request:

```json
{
  "type": "text_editor_20250728",
  "name": "str_replace_based_edit_tool",
  "max_characters": 10000
}
```